**A contract reads as freely assignable, but it's listed on the purchase agreement's Required Consents schedule. My understanding is that the schedule wins in the integration-management tracker. Right?**

Right. The integration-management skill in Anthropic's claude-for-legal corporate-legal plugin first classifies each contract's assignment mechanism, which normally determines its tier. Any contract flagged in the Required Consents schedule of the purchase agreement (PA), however, is overridden to Tier 1 whatever mechanism it was given.

Tier 1 is the Required Consents tier: these contracts are named in the PA schedule, they come with a hard deadline, and consent must be obtained. When Claude creates the tracker entry for a Tier 1 contract, the skill has it fill in the `pa_deadline` field from that same Required Consents schedule.